Engineers on a research vessel want local copies of their institute's plugin builds to read while offline. The first sync tool pulls everything again at each port call and saves files under whatever name the server suggests, so older builds keep disappearing.

Three practices for the Plugins API (Claude Enterprise only) fix this. First, download each version once: its files never change, and every download counts toward the limit on read requests. Second, detect new work cheaply by reading the plugin, and whenever its `served_version_id` or `latest_version_id` is unfamiliar, call `GET /v1/organizations/plugins/{plugin_id}/versions` to find the versions not yet held. Third, ignore the `Content-Disposition` file name, which is derived from the plugin's name and is not unique. A name built from both IDs, such as `plugin_01Hq3vX8kZcN2mB7pR4tY9wL_pluginver_01Km7tL4pR9xF5sU2zV3jP6q.zip`, keeps one build from overwriting another.